A mobile developer leaves Claude Code open over a long lunch. On returning, she notices that some tokens were used although she typed nothing, and she wonders whether something is broken.

Some background token usage is expected. Two Claude Code features, session recap and idle compaction, can use tokens while the user is idle. Each has its own conditions for when it runs, and each can be turned off, so she can disable either or both if she doesn't want them drawing on usage while she is away.

They are not the only possible causes. Session-scoped scheduled tasks, messages from her other sessions, background command check-ins, and goal check-ins can also send requests during idle time. Running `/usage` at the Claude Code prompt shows her current token usage.